**Q: My Claude Code Stop hook opens the transcript file and digs through it just to get the last thing Claude said. Is there a less fragile way?**

Yes. Claude Code 2.1.47, released February 18, 2026, added a field named `last_assistant_message` to the input that Stop hooks receive. It holds the text of the final assistant response, so your hook can read that one field and drop the transcript parsing. The same release added the field to SubagentStop hook inputs, so hooks on either event can take the same shortcut. Run `claude --version` to confirm that you have 2.1.47 or later before you remove your parsing code, since the field arrived in that version.